**`Review what <plugin> can do`**

`Review what <plugin> can do` is a warning that `claude plugin install` or `claude plugin enable` can print in Claude Code. The lines beneath it list broad permissions the plugin gives itself, such as running any shell command without asking. Read them, and remove the plugin if you don't accept them. The warning needs feature-flag fetching, and it omits some things a plugin can run, such as MCP servers, so you still need to review each plugin before installing it.